# Troubleshooting: Claude Code isn't behaving as expected on a Claude for Government device

This entry applies to the Claude Code command-line tool (early access in Claude for Government) on a device with managed settings that point users to the agency's **Cloud gateway** sign-in.

## Symptom: Claude Code uses Amazon Bedrock and never asks for the gateway sign-in

**Likely cause:** A cloud provider such as Amazon Bedrock was selected earlier, either in the user's environment or in their Claude Code settings. Whenever the user lacks a gateway sign-in, that selection applies and Claude Code uses the provider in place of requiring sign-in. This can happen on a device where the user has yet to sign in for the first time, or where an earlier sign-in has expired.

**Why it matters:** The organization's Claude Code settings, set on the **Config** page, reach the command-line tool through a gateway sign-in and by no other route.

**Fix:** Remove the provider selection from the device. After the user signs in, run `/status` inside Claude Code and confirm that **API provider** reads **Cloud gateway**.

## Symptom: a change on the Config page hasn't appeared yet

A running Claude Code fetches the organization's settings hourly. It also fetches them before each start, so starting a new session as a signed-in user is the way to confirm the change.

## Symptom: cloud sessions, Remote Control, or cloud scheduled tasks are missing

Nothing is misconfigured. These features depend on a claude.ai account, and such features are out of reach for the command-line tool under Claude for Government.

## Symptom: Fast mode can't be used

This is expected as well. Claude for Government does not make Fast mode available to the command-line tool.